**Briefing: the Claude Tag context update of August 13, 2026**

**The product.** Claude Tag is Anthropic's way of adding Claude to a Slack channel, where it works alongside the team. Claude answers when someone @-mentions it, and it can also respond proactively, meaning without being tagged, when it thinks it can be helpful.

**What changed.** In an article titled "Claude Tag now reads even more of the room," dated August 13, 2026, Anthropic announced that Claude Tag now draws on three inputs to decide when to contribute to a conversation:

1. context from across the Slack channel,
2. its memory, and
3. the standing instructions that users have given it.

Claude now looks at all messages in the channel to understand the full context before it determines whether to join a conversation unprompted.

**The reported result.** According to Anthropic, the update made Claude roughly 30% better at determining when, and when not, to respond proactively.

**Cost.** Anthropic said the update came at no additional cost as of the announcement. Holding more context does increase Claude Tag's usage, but the additional context does not count toward usage or spend limits on any plan.

**Availability.** The update went live across Claude Tag on the day it was announced. Claude Tag is available for Claude Teams and Enterprise customers.